**Is it only my custom tools that can ask for sign-off, or built-in and MCP calls too? Java client, async tools on.**

All three kinds of call can ask. In a Claude Managed Agents (beta) session with async tools, where the agent keeps working while calls are open, check the permission field on `agent.tool_use`, `agent.mcp_tool_use` and `agent.custom_tool_use` events. The field is `evaluated_permission`, spelled `evaluatedPermission` in Java and PHP and `EvaluatedPermission` in C# and Go.

A value of `ask` means the call needs a review. Send your decision as a `user.tool_confirmation` event, and keep reading the stream while the review is pending. For a custom tool call, the confirmation has to go out before its result. The pending call doesn't stop the agent's other work.